**Which JSON field sets an Anthropic profile's name?** *I've stared at my config and can't spot one.*

The name comes from the file name. A profile is a named configuration file that the Claude SDK and the `ant` CLI both read, so `configs/production.json` under the configuration directory defines a profile called `production`.

You can select it in either of two ways:

```bash
export ANTHROPIC_PROFILE=production
```

```bash
ant profile activate production
```

The `ant` command writes the one-line `<config_dir>/active_config` file. When both are in play, `ANTHROPIC_PROFILE` wins. Check its spelling too: if the profile that it names is missing, the SDK reports an error instead of trying the next credential source.